`/law-student:cold-call-prep`, in the Law Student plugin of Anthropic's anthropics/claude-for-legal repository, treats facts-level questions as the warm-up of in-class questioning. They cover who the parties are, what happened, the procedural posture, what the trial court and the appellate court below did, and why the case is in the casebook. Its holding/rule questions ask for the holding in one sentence, the portable rule that comes out of the case, and how the student would phrase that rule in an outline.